**Decision guide: has a single agent been outgrown?**

A single-agent system runs one LLM in one context window with all its tools. Anthropic's article "Building multi-agent systems: When and how to use them" (January 23, 2026) names three signals that such an agent has been outgrown. Two of them come with an alternative that keeps the single agent in place.

**Is the agent approaching its context limits?** If it routinely uses large amounts of context and its performance is getting worse, context pressure may be the bottleneck. Anthropic notes that recent advances in context management, compaction among them, are shrinking this limitation and letting single agents keep effective memory across much longer horizons.

**Is it managing too many tools?** At 15-20+ tools, the article says, the model spends significant context and attention just understanding its options. Anthropic's advice is to consider the Tool Search Tool before moving to a multi-agent architecture. That tool lets Claude discover tools dynamically, on demand, instead of loading every definition upfront. By Anthropic's account this can cut token usage by up to 85% while improving tool selection accuracy.

**Does the work break into independent pieces?** When a task decomposes naturally, parallel subagents (separate agents, each working on one piece) can provide substantial speedups. The article's examples are research across multiple sources and tests for multiple components.

**How firm are these thresholds?** Anthropic presents them as practical guidelines for current limits, not fundamental constraints, and says they will shift as models improve.